**Rotating the token that triggers a Claude Code routine**

To replace the bearer token that an alerting system uses to start a Claude Code routine (a saved prompt, repositories and connectors on Claude Code on the web), generate a fresh one; doing so revokes the old token. Rotation cannot be done through a public API, because none is offered for managing these tokens. Both generating and revoking happen in the web UI, in that routine's API trigger settings at claude.ai/code/routines. These tokens authenticate the routine fire endpoint, which is experimental, and their semantics might change.